A back-and-forth conversation was written as a single string under Text Completions in the `anthropic` Python SDK 0.x, with `HUMAN_PROMPT` and `AI_PROMPT` marking the speakers. Porting it to Messages turns each marked turn into a list entry with the role `user` or `assistant`, in alternation.

```python
# Before
prompt = f"{HUMAN_PROMPT} Name a planet.{AI_PROMPT} Mars.{HUMAN_PROMPT} Another?{AI_PROMPT}"

# After
messages = [
    {"role": "user", "content": "Name a planet."},
    {"role": "assistant", "content": "Mars."},
    {"role": "user", "content": "Another?"},
]
```

A single question needs just one `user` entry in `messages=`. Any instruction text that came before the first `HUMAN_PROMPT` goes to `system=` on `client.messages.create()`.